`mix-blend-mode: multiply` makes images vanish in dark mode when it is used in an MCP-app widget, the in-chat UI an MCP server renders inside the host's iframe. Anthropic's `build-mcp-app` skill handles this with a CSS rule that resets the blend mode to `normal` for `.thumb` elements whenever the root element carries the `dark` class, which the widget sets when the host's theme is dark.

```css
:root.dark .thumb { mix-blend-mode: normal; } /* multiply → images vanish in dark */
```